**`addin.access`, `thumbs`, and `file.upload`**

`addin.access`, `thumbs`, and `file.upload` are three slugs that an admin can list in `disabled_features`, the configuration key that turns off features of the Claude for M365 add-ins. `addin.access` is a kill switch: the add-in refuses to run. `thumbs` blocks response feedback, meaning the thumbs up and thumbs down controls and the follow-up prompt. `file.upload` blocks attaching files to the conversation.